You have a task sentence, a list of criteria and a cap of five iterations, and you want a Claude Managed Agents session to work against them. In Python these become `description`, `rubric` and `max_iterations` in one event dictionary, whose `type` is `user.define_outcome`. It travels through the same method as ordinary messages, `client.beta.sessions.events.send`. Since this report depends on live prices, its agent must have `web_search` and `web_fetch` enabled.

```python
STARTER_RUBRIC = """- Includes a summary table with one row per competitor
- No placeholder text, TODOs, or empty sections remain
"""

outcome = {
    "type": "user.define_outcome",
    "description": "Write a competitor-pricing report as report.md",
    "rubric": {"type": "text", "content": STARTER_RUBRIC},
    "max_iterations": 5,
}
client.beta.sessions.events.send(session_id=session.id, events=[outcome])
```